**Just added the Small Business plugin in Claude. Will I have to re-explain my bakery every time I ask for something?**

Run `smb-onboard` and you won't need to. It is the setup skill of the Small Business plugin, a skill being a set of instructions Claude follows for a specific task. `smb-onboard` asks about your business, helps you connect your tools and saves your context so that every other skill in the plugin knows it. It works with all connectors. To start it, type `/` in the chat bar and pick it from the list, or tell Claude in plain English that you want to set up the plugin for your business.